`bond_price` is a tool on the LFA MCP Server, which provides analytics from LSEG (London Stock Exchange Group) to the LSEG Financial Analytics Plugin. It calculates bond pricing, valuation and analytics. A bond can be identified by ISIN, RIC, CUSIP or AssetId. The tool returns yield, duration, convexity, accrued interest and DV01, the change in value for a one-basis-point move in yield. What-if scenarios are supported through price or yield overrides.